Past reviews do not update themselves when risk calibration gets stricter in Anthropic's Product Counsel plugin. After a pattern moves from "fine" to "needs a real look", `/launch-review` and `/is-this-a-problem` begin flagging it, but an earlier review takes on the new posture only if it is re-run. Adding a review category gives `/launch-review` an extra section and gives `/is-this-a-problem` something new to pattern-match in triage. Under a stricter claims posture, `/marketing-claims-review` marks more wording for substantiation or reframing. These effects are the examples given in `/product-legal:customize`, a skill in the anthropics/claude-for-legal repository.